Changing who receives the Claude Office add-in does not require a redeployment, since the user assignment in the Microsoft 365 Admin Center can be edited afterward. A small initial rollout therefore leaves room to expand. For a first deploy, an admin assigns the add-in to **Just me** or to a pilot group, checks that it works, and only then broadens the assignment. This advice comes from the setup wizard of the claude-for-msft-365-install plugin in Anthropic's `anthropics/financial-services` repository.